An engineering manager set a spending cap on an overnight code-migration agent running on Amazon Bedrock. The job turns out larger than planned, and he wonders whether to raise the cap or drop it and put it back tomorrow.

Claude Managed Agents on Amazon Bedrock (beta) exposes the cap as `budget`, the session's enforced spend ceiling, in Update Session (`POST /anthropic/v1/sessions/{session_id}`). Sending an object replaces the budget of a session that was created with one. Sending `null` removes it:

```json
{"budget": null}
```

Omitting the field keeps the current budget. Changes are allowed until the session is terminated.

Dropping the cap temporarily will not work, because a removed budget cannot be re-added. A session created without a budget cannot gain one later either. Since he wants a ceiling tomorrow, he replaces the budget with a higher one rather than removing it.